A quantity in a TRES Finance tax-lot export can disagree with the number shown in the Assets UI, and the tres-report-advisor skill (TRES Finance plugin for Claude Code) treats that difference as expected. Current balance should be read from Asset Balances (`RAW_BALANCES`), which the skill names as the source of truth. The gap can arise because lot-level inventory, rather than the wallet's current balance, is what appears in the Cost Basis Stack report.